Changing how the Claude Managed Agents × CopilotKit finance assistant is defined does not create a second agent; it yields a new version of the existing one, which every session references by ID. After editing the definition file and publishing, the developer restarts the server, since sessions are pinned to the version in the lockfile (`claude-lock.json`). The publishing step, which reconciles all files tracked by that lockfile and is otherwise not repeated after first setup, is `ant apply` with no arguments.